**Our ops lead won't enable a setting called "API / Terraform read-only mode." Is she right to worry?**

*She reads the name as "the API becomes read-only," and our nightly Claude Tag scripts write settings.*

The name points the wrong way. **API / Terraform read-only mode** is the claude.ai label for Claude Tag read-only mode, an organization setting that restricts people making manual changes in claude.ai and Slack. It places no restriction on the Claude Tag API or on Terraform. Each endpoint returns the same response with the mode on as with it off, so your nightly scripts see no difference. The Claude Tag API is in beta and is available only to Claude Enterprise organizations.